**Two RBAC Groups with the same name**

A Claude Enterprise organization can rename an RBAC Group to "Engineering" through the Claude API even if another group already uses that name. The Update RBAC Group endpoint does not require names to be distinct, and it selects the group to change by its ID in the path parameter `rbac_group_id`. The reason is that uniqueness is not enforced on the `name` field. The RBAC Groups API is Enterprise-only, and groups with source type `"scim"` (provisioned by an identity provider) remain unmodifiable via the API.